**Q: How do I stop the MCP Inspector from opening that extra GET stream to my HTTP server? Does it work for every connection type?**

Set `suppressNotificationStream` to `true` in the server's catalog entry, and the Inspector will not open the standalone `GET` notification stream. The default is `false`.

```json
"my-server": {
  "type": "streamable-http",
  "url": "https://api.example.com/mcp",
  "suppressNotificationStream": true
}
```

It does not work for every connection type. The field applies only to legacy-era Streamable HTTP connections. The era comes from the entry's `protocolEra` field, which defaults to `legacy`, so the example above qualifies.